Typing a call wrapper for a TypeScript browser driver starts with three values: the call's context, the operation's name, and its input. In the beta browser toolset of the Anthropic TypeScript SDK, `@anthropic-ai/sdk/helpers/beta/toolsets` exports the context type, `BetaToolsetCallContext`. `@anthropic-ai/sdk/resources/beta` exports the other two, `BetaBrowserMemberName` and `BetaBrowserMemberInput`. They annotate the method declared `protected override async execute(ctx, name, input)`. Overriding it marks all members as implemented, so turn off unserved ones through `configs`.

```typescript
protected override async execute(
  ctx: BetaToolsetCallContext,
  name: BetaBrowserMemberName,
  input: BetaBrowserMemberInput
) {
  const callId = ctx.toolUse?.id ?? "-";
  console.log(callId, name);
  return await super.execute(ctx, name, input);
}
```